An agency developer inherited a Windows fitness-class app with live video and could not tell which Zoom product it was built on. Some of the screen logic seemed to assume ordinary Zoom meetings.

The first check in the Zoom plugin's Video SDK Windows preflight runbook (anthropics/knowledge-work-plugins) is to confirm the integration surface, meaning which Zoom product the app really uses. The runbook applies to a Video SDK custom session flow for Windows, not the Meeting SDK. The developer should then verify that the UI and state are driven by session events rather than meeting semantics, which is exactly where this app's screen logic needs a look. If the app runs on a wrapper platform, one more item applies: the runbook says wrapper platforms require JS/native bridge synchronization checks, covering the link between the JavaScript side and the native side.